A backend developer at a logistics firm has read about building with AI for months, but she learns faster by trying things herself and by questioning the people who made a tool. She wonders whether the company behind Claude ever runs an event where she could do both.

It does. Code with Claude is a series of developer events hosted by Anthropic. Each event offers a day of hands-on workshops, live demos of new capabilities, and conversations with the teams behind Claude. The workshops suit her wish to practise, the live demos show new capabilities in action, and the conversations put her in contact with the teams themselves. The series has included events announced for San Francisco (May 6), London (19 May) and Tokyo (10 June 2026).